**Key policy tab in the AWS KMS console**

The **Key policy** tab in the AWS KMS console (https://console.aws.amazon.com/kms) is where the policy is replaced on an existing key that serves as a customer-managed encryption key (CMEK) for Claude Platform. Open the key and click that tab, then:

1. Click **Switch to policy view** if it is shown.
2. Click **Edit**.
3. Replace the JSON with your key policy.
4. Click **Save changes**.